**Q: Some of my Claude API calls are background work. How do I keep them on standard capacity? I tried guessing values like "priority" and "low".**

Neither guess is a valid value. The `service_tier` parameter of the beta Messages API (`POST /v1/messages`) takes exactly two: `"auto"` and `"standard_only"`. Anthropic offers different levels of service for API requests, and this optional parameter determines whether a request uses priority capacity (if available) or standard capacity.

For your background work, send the standard-only value:

```json
{"service_tier": "standard_only"}
```

The other value is `"auto"`. Note the condition on priority capacity: a request can use it only if it is available. Because `service_tier` is a body parameter, you can choose a value separately for each request.